**Ready-made ways to serve a self-hosted queue**

Ready-made code exists for the process that claims Claude Managed Agents sessions and executes their tool calls on your hosts. The Python, TypeScript, and Go SDKs each include one, and so does the `ant` command-line tool. Teams that use a sandbox provider such as Modal, Daytona, or Cloudflare can follow the guide that the provider publishes. These ready-made processes are the prebuilt environment workers for self-hosted sandboxes, a beta feature.